**Is there one place to wrap all browser actions, say for timing them or sending them to a remote browser? I'm writing a driver with Anthropic's Python SDK.**

Yes: override `execute(context, name, input)` in your `browser_toolset_20260801` driver. Calling `super().execute(...)` inside it lets your code run around every call. Omitting the `super()` call lets you forward every call to a remote browser.

There are two consequences. First, `execute` runs after `url_policy`, `file_policy` and the `confirm` approval callback, so an input you modify there is never checked. Second, the override marks every member tool as served. The model is then offered each member that is on by default, whether or not your backend handles it. Disable the unsupported ones through `configs`, for example `{"zoom": {"enabled": False}}`.